**Schema unchanged, but I added a tool and latency jumped. Related?**

*My Claude API requests on Claude Sonnet 5 use structured outputs and tool use together. The output schema is identical to yesterday's. Only the list of tools changed.*

It can be. The API compiles schemas for structured outputs into a grammar and caches the result. When a request combines structured outputs with tool use, changing its set of tools invalidates that grammar cache, even if the JSON output schema is untouched. Without the cached grammar, you wait for compilation again. Keeping the tool set the same across requests avoids this kind of invalidation. The rule covers Claude Sonnet 5, Claude Mythos Preview and all other models with a version number of 5.5 or lower.